# Code review: a session cost status line for Claude Desktop on 3P (macOS and Linux)

This shell script is proposed as the `sessionStatusLine` program for Claude Desktop on third-party (3P), which shows the first line that the program prints above the message box. `format-money` is a made-up helper stored in `/opt/example/bin`.

```sh
#!/bin/sh
cost=$(sed -n 's/.*"total_cost_usd":\([0-9.]*\).*/\1/p')
[ -n "$cost" ] || exit 0
format-money "$cost"
```

**Blocking: the bare `format-money` call.** A command that isn't found produces exit code 127 on macOS and Linux, and the line won't show. Call the helper as `/opt/example/bin/format-money`, and give every other tool its full path as well.

**Approved: exiting silently when `cost` is absent.** Showing no line is better than showing $0. One way `cost` goes missing is a failed read of the usage ledger, the local record of cost estimates. Claude Desktop then writes `runs without the session's cost` to `main.log`, with the cause. No fix is needed if `cost` reappears after a later turn ends or the app regains focus.

**Note for support staff.** A run that prints nothing isn't logged. An empty search for `sessionStatusLine` in `main.log` therefore fits two cases: this silent exit, or a key that never reached the app. Restart Claude Desktop and check which configuration source applies.

**Requested test.** Before merging, run the installed script in a new terminal window with Claude Desktop's working directory and `PATH`, which reveals the script's own error messages:

```bash
cd /
echo '{"session_id":"test","cost":{"total_cost_usd":1.24}}' | env -i HOME="$HOME" PATH=/usr/bin:/bin:/usr/sbin:/sbin /opt/example/bin/status-line
echo "exit code: $?"
```